**Dropping the helper that moves the cache point by hand**

Mei wrote a small function for her travel-planning chatbot that finds the last message on every call and shifts the caching tag onto it. The Messages API can do this for her through automatic caching, a form of prompt caching.

Instead of putting `cache_control` on one message, she passes it at the top level of `messages.create()`, beside `model` and `messages`, so it applies to the whole request. In the Python SDK the argument is `cache_control={"type": "ephemeral"}`. The API then puts the marker, the point where cached text ends, at the end of each request, so it moves forward as the conversation grows.

The API doesn't remember settings from earlier requests, so Mei includes the field in every request, not just the first. On Amazon Bedrock (`bedrock-runtime`), models without automatic caching there return a 400 error for this field.